A contractor joining a stationery brand's product-description project has been told the agents will run on the company's own Docker Compose hosts. She can't reach the material for setting that up and doesn't know whom to ask.

Self-hosted Claude Managed Agents requires access to be granted, and there are two routes. If the company has none yet, it requests access by contacting its Anthropic account team. If she belongs to a Claude Console organization that already has access, she signs in to the Claude Console at https://platform.claude.com, switches to that organization, and reloads the page she was trying to view. The switch must be to the organization that holds the access, so her first question to the brand is whether such an organization exists and whether she is a member.